Marta coordinates a museum's exhibition build, and her contractor calls happen every week. She keeps a saved paragraph of instructions for summarizing a call, and she expects to paste it into the project channel again under every new transcript.

Claude Tag makes the repetition unnecessary. Marta sends her instructions a single time in the project channel as a standing responsibility, which is a job Claude keeps doing after that one message. From then on, whenever the call recorder posts a transcript, Claude reads it and answers in the thread of that post. This relies on the recorder including @Claude in its transcript posts and on Respond automatically being on for the channel. If that setting is off, Claude replies only when a person tags it and ignores the recorder's posts.